**The workspace where keys end with their creator**

Removing a user from an organization normally leaves workspace API keys running on Claude Platform. There is one workspace in which a key is tied to whichever member made it, so the key becomes unusable once that person is no longer in the organization. If you script offboarding with the Admin API, expect this outcome for keys in the Claude Code workspace.